**Q: Claude Code stopped halfway through a task and a prompt says "Blocked by auto mode". I actually wanted it to run that command. Do I have to start over?**

No. Auto mode is the Claude Code permission mode in which a classifier reviews tool calls in place of routine permission prompts, and it sometimes blocks an action you intended. When Claude stops and you see the `Blocked by auto mode` prompt, allow the action from that same prompt. Claude can then retry it.

If the blocked action is a shell command, you can choose **Always allow**. With that choice, Claude Code can also add a permission rule for that exact command.